# Lint rules for tool definitions that Claude calls from code

A team can catch several programmatic tool calling problems before a request reaches the Claude API. Programmatic tool calling lets Claude call tools from code in a code execution container, on supported models such as `claude-sonnet-5-6`, with the code execution tool at `code_execution_20260120` or later. In these rules, a "code-callable" tool is one whose `allowed_callers` includes a code execution tool version.

| Rule | Flag when | Reason |
| --- | --- | --- |
| L1 | A code-callable tool sets `strict: true` | Strict tools from structured outputs are not supported with programmatic calling |
| L2 | The request sets `disable_parallel_tool_use: true` and uses programmatic calling | The combination is not supported |
| L3 | A code-callable custom tool has a reference cycle in `input_schema` | The request fails with `400 invalid_request_error`, and the message contains `Circular $ref detected` |

**Implementing L3.** The restriction concerns recursive references, meaning a `$ref` that leads back to itself, as when a schema refers to itself. The check should follow references and report a cycle.

**Suggested fixes for L3.** Consider a `build_filter` tool in which a filter has a `negate` property that is itself a filter. One repair replaces the recursive property with a plain object and moves the shape into prose:

```json
"negate": {
  "type": "object",
  "description": "Another filter with the same fields as this one."
}
```

The other repair spells out the nesting to a fixed depth, such as two levels, and lets the `description` on the innermost level explain any further nesting. Both leave a schema with no cycle.

**Suggested fixes for L1 and L2.** Remove `strict: true` from a tool that the code has to call, and remove `disable_parallel_tool_use: true` from the request.